**Q: Can a Claude Code plugin give Claude a command-line tool it can call by name, without a full path? Some of my users are on PowerShell.**

Yes. Put the files in a `bin/` directory at the plugin root. While the plugin is enabled, those files are on the `PATH` of the shell that the Bash tool uses, so Claude runs them as bare commands. PowerShell depends on sandboxing: a command that Claude runs through the PowerShell tool outside the sandbox also finds the plugin's `bin/` files on its `PATH`, but a sandboxed PowerShell command doesn't see them there. If a bare command works for some of your PowerShell users and not others, check whether their commands run in the sandbox.